Claude for Android includes a "Delete Account" option under Account Actions. To use it, open the Claude app and tap the menu button in the upper left corner, tap your initials in the lower left corner, and tap "Profile." Under Account Actions, tap "Delete Account," then tap "I Understand" to confirm. Deletion is permanent. Pro and Max subscribers first cancel and let the subscription lapse, and account settings note if support must be contacted instead.